# How to evaluate a Claude Text to SQL system with Promptfoo

Checking that generated SQL runs is not enough. The Claude Cookbook guide "Text to SQL with Claude" (September 23, 2024) cautions that a well-formed query can still return the wrong answer, that a working query may not be the best route to the result, and that requests vary from simple to very complex. It handles this with Promptfoo, an open source toolkit for evaluating LLMs.

**1. Configure the models.** The guide's configuration is `evaluation/promptfooconfig.yaml`, and it covers both a Haiku model and a Sonnet model. Model type is the first of five dimensions under test.

**2. Cover the other four dimensions with tests of varying difficulty.**

- *Syntax:* the SQL is valid and executes without errors.
- *Query semantics:* the SQL reflects the question's intent through the right tables, joins, aggregations and groupings.
- *Result correctness:* the SQL is run on a test database and its output is compared with the expected outcome.
- *Complex queries:* the system copes with multi-table joins, subqueries, window functions and complex aggregations.

**3. Run the evaluation.**

```
promptfoo eval
```

**4. Render the results.**

```
promptfoo view
```

**5. Weigh quality against cost.** The guide's chart comes from one recorded run that compared Claude 3 Haiku with Claude 3.5 Sonnet. In that run Claude 3.5 Sonnet passed the assertions more consistently, while its latency, cost and token usage were higher than those of Claude 3 Haiku. The chart's values are hardcoded and describe those two older models only. Run the evaluation again on current models, replace the numbers with your own, and choose the tradeoff that suits your use case.